**Design note: exits and cleanup in Anthropic's example Python async tool loop**

Async tools on the Claude Messages API let an application mark a slow call as `running` and send its outcome in a later result. Anthropic's example loop, written with the Python SDK, defines exactly when it stops and what it leaves behind.

*Ended turns.* If Claude finishes its turn and no call is running, the loop is done. If a call is still running, the loop waits for one to finish, for at most 30 minutes, and then sends the late results. When that time passes with nothing finished, the loop ends.

*Other stop reasons.* A response that stops for something other than a tool call or the end of the turn, such as `max_tokens`, also ends the loop. That response is not added to `messages`.

*Failed requests.* The SDK retries a failed request 2 times by default. The example client allows up to 10 retries, so a brief API overload doesn't kill the loop in the middle of a running call.

*Cleanup.* Every exit passes through a `finally` block, including a failed request or an error raised during a wait. The block does three things. It puts final results that were never sent into `messages`, it stops the work behind each running call, and it records a `failed` result in `messages` for each of those calls.

*Storage order.* A response enters `messages` only after all of its tool calls have results. While the loop holds a call to `wait` (the tool that Claude calls to wait for a result) unanswered, that response is not yet stored. An error during the hold therefore leaves no unanswered call, and cleanup has no wait call to answer.